**`/agents` layout in Claude Code 2.1.97 and 2.1.98**

`/agents` in Claude Code received a tabbed layout in version 2.1.98. The Running tab shows live subagents, while the Library tab adds two actions, Run agent and View running instance. One release earlier, 2.1.97 had added a `● N running` indicator that appears next to agent types with live subagent instances.